**Q: Do we redo trust setup every time a customer creates a new agent in Claude Managed Agents? What's involved?**

Trust is set up once per customer. For workload authorization grants (beta, by request), the JWTs that identify an agent and its organization, the four steps are:

1. Tell the customer which scopes to request. If customers can have several accounts, give each account an identifier to set as `aud_tenant`.
2. Get the customer's issuer URL through a channel that confirms their identity, and check that it starts with `https://identity.anthropic.com/issuers/`.
3. Store the full URL with the customer's account or accounts.
4. Give the customer a way to decide what their agents may do, either one policy for all agents or access narrowed by workspace or agent ID.